**`cache_creation_input_tokens` and `cache_read_input_tokens`**

`cache_creation_input_tokens` and `cache_read_input_tokens` are fields found on each result message in the Claude Agent SDK. Their purpose is tracking prompt cache tokens. They are relevant when tuning how a system prompt is cached, for instance after a TypeScript app splits its custom `systemPrompt` into static and per-request parts with the `SYSTEM_PROMPT_DYNAMIC_BOUNDARY` marker.